**Q: Could I just use the current time or a counter for the Zoom OAuth `state`, and keep it in a browser cookie?**

No on both counts, according to the best practices in the Zoom plugin's OAuth skill in Anthropic's knowledge-work-plugins repository. The `state` value, which protects the flow from Cross-Site Request Forgery (CSRF), should follow three rules. It should be cryptographically random, which excludes timestamps and sequential IDs. It should be stored server-side in the session, not in client-side cookies. Finally, it should be deleted after verification so that it is used only once. The guide's examples do this as follows:

```javascript
const state = crypto.randomBytes(16).toString('hex');
req.session.oauthState = state;
```

Once the callback has confirmed a match, they run:

```javascript
delete req.session.oauthState; // One-time use
```